**Choosing a version when enabling web search**

To let Claude search the web from a Messages API request, a developer adds one item to the `tools` list, and that item has one value that varies by version and one that never changes. The version is chosen through `type`, which should be copied from the tool reference's list of current versions. A September 2026 Claude Academy demo running on `claude-sonnet-5` (Claude Sonnet 5) set it to `web_search_20260209`. The unchanging value is `name`, which is always `web_search`.

```json
"tools": [
  {"type": "web_search_20260209", "name": "web_search"}
]
```